**Q: Smaller Claude model means smaller caching minimum, right? So Haiku caches shorter prompts than Sonnet?**

A: That depends on the version. Claude Haiku 5.5 caches prompts from 512 tokens, but Claude Haiku 4.5 needs 4,096 tokens, more than any of these Sonnet versions. The minimum cacheable prompt lengths are:

- 512 tokens: Claude Sonnet 5.6, Claude Sonnet 5.5, Claude Haiku 5.5
- 1,024 tokens: Claude Sonnet 5, Claude Sonnet 4.6
- 4,096 tokens: Claude Haiku 4.5

An 800-token prompt is long enough on the first group only. These figures apply wherever the model is offered on the Claude API, Claude Platform on AWS, Claude Models on Google Cloud (Google managed) and Claude in Microsoft Foundry. Shorter prompts run uncached without an error.